`enabled_events` belongs to each organization webhook endpoint, the URL where Anthropic sends events about a Claude API organization (beta). You fill it with event types when you create the endpoint or update it, and the endpoint receives the types you listed. Three groups are user profile events (delivery isn't live), encryption key events, and customer-owned storage events. Other event types exist, and the API reference for creating an endpoint lists them under `enabled_events`.